**Q: A coworker shared a Claude artifact that makes calls through her connector when I open it. Whose access is it using, and is there a log entry for when she set that up?**

With Live sharing, it uses her access. A member can turn on Live sharing for one of their connectors (an MCP server) on an artifact. The calls that member approved then run with that member's access when other people view the artifact, as far as the organization's sharing settings allow. Results of those calls can be saved in the artifact.

The Compliance API activity feed records the moment Live sharing is turned on as `claude_artifact_connector_share_created`:

```
GET /v1/compliance/activities?activity_types[]=claude_artifact_connector_share_created
```